**Track tools in Viberate music data**

The Viberate music data plugin, listed in the Claude marketplace on claude.com, has four tools whose names begin with `get_track_`:

```
get_track_chart
get_track_details
get_track_metrics
get_track_spotify_playlists
```

Each of the four has a counterpart with the same ending among the plugin's artist tools: `get_artist_chart`, `get_artist_details`, `get_artist_metrics` and `get_artist_spotify_playlists`. The plugin's stated purpose is to bring music industry data on artists, tracks, festivals and charts inside Claude.